**If my app can already unassign one phone number from a Zoom Phone call queue, the same scope is listed for unassigning all of them, isn't it?**

Yes. In the granular scopes reference of the Zoom plugin, a partner-built plugin in anthropics/knowledge-work-plugins, the call queue endpoints Unassign a phone number and Unassign all phone numbers share `phone:delete:call_queue_number`, written as `phone:delete:call_queue_number:admin` or `phone:delete:call_queue_number:master`.

Putting numbers onto a queue takes a different OAuth scope. Assign numbers to a call queue uses `phone:write:call_queue_number:admin` or `phone:write:call_queue_number:master`. All of these carry one of the two suffixes.